Getting a new hire paid involves an employee record, a pay rate and schedule, a classification, tax withholding, enrollment in benefits before its deadline, and a date when paid time off (PTO) starts accruing. Letting them in to work involves email, a phone, the software they need, keys to the building or shop, an alarm code, an assigned vehicle and a fuel card. Anthropic's Small Business plugin sorts these into the "payroll and benefits" and "access and accounts" groups of the onboarding checklist in its hiring-screener skill.